Reading only `output_tokens` and `thinking_tokens` from a Claude API response misses some of the model calls behind it. Both counts omit the summary written during compaction, any call to the advisor tool, and any attempt that came before a server-side fallback. A developer who wants those calls finds each one as an entry in `usage.iterations`, with the limit that these entries report no thinking count of their own.